**`NODE_EXTRA_CA_CERTS` in Claude Code**

`NODE_EXTRA_CA_CERTS` identifies the file from which Claude Code reads custom CA (certificate authority) certificates. Only certificates that can be read in full are used, which Claude Code reports as `Claude Code used only the certificates that it could read in full from the NODE_EXTRA_CA_CERTS file`. A file with no readable certificate is ignored entirely, with the message `Claude Code ignored all of the NODE_EXTRA_CA_CERTS file: it holds no certificate that Claude Code can read`.